**Q: Is there a system-message trick for swapping models mid-conversation, like the ones for tools and prompts? I want to keep my Claude API cache warm.**

No. Prompt caches on the Claude API are scoped to one model, so an entry written by one model can't be read by another. A model switch rebuilds the tools, system and messages caches, and no cache-preserving form of it exists.

If lower cost is the goal, change the architecture instead of the model. Leave the agent's main loop on a single model so that its long prefix keeps getting cache hits. When a piece of work can be done by a cheaper model, spawn a subagent (a separate call or loop dedicated to that sub-task) and run it there.